Thinking is the capability that lets Claude, Anthropic's AI assistant, take time to reason before it replies. Claude can also respond near-instantly, so both ways of answering are open to it. Thinking is suited to problems that call for careful analysis, where Claude can work through the problem step by step and then give its answer.